A customer who asks a Claude support chatbot a question with a lengthy answer may otherwise wait in front of an empty window until every word has been generated. Sending the reply out bit by bit changes how long that wait feels, and it can keep people more engaged and more satisfied. The technique that provides this progressive delivery is called streaming.